**Q: I upgraded anthropic-sdk-go and my `client.Beta.Files` responses look different. Did the beta Files API change under me?**

The SDK changed what it sends. Version 1.68.0 of the Anthropic Go SDK, released 2026-08-27, stopped attaching the dated beta headers `files-api-2025-04-14` and `skills-2025-10-02` to requests from `client.Beta.Files` and `client.Beta.Skills`. From that release, those two beta services returned the same shapes as the generally available `client.Files` and `client.Skills`, and their Go type names kept a `Beta` prefix.

The older beta shapes did not disappear from the API with that release. A request made over raw HTTP that still sends `files-api-2025-04-14` or `skills-2025-10-02` keeps receiving the beta shape, so hand-written HTTP calls and SDK calls can return different structures.